**The npm package goes out before the registry entry**

When an npm-based local MCP server is released through the example GitHub Actions automation, the package reaches npm before the server is published to the MCP Registry, which is still in preview. The job checks out code with `actions/checkout@v5`, sets up Node.js using `actions/setup-node@v5` and `node-version: "lts/*"`, then runs `npm ci`, `npm run test --if-present` and `npm run build --if-present`. Next comes `npm publish`, given `NODE_AUTH_TOKEN: ${{ secrets.NPM_TOKEN }}`. The remaining steps install and verify `mcp-publisher`, log in, and run `./mcp-publisher publish`.